`<system-note>` and `<session-context nonce="...">` are XML-style tags that wrap some Anthropic-added text inside a `text` block in Compliance API transcripts (Claude Enterprise only) of Claude Tag and the new projects experience. `<system-note>` holds a note for Claude, such as how to handle the message or what changed in the session. `<session-context nonce="...">` holds the session's instructions and context, for example a project's instructions and memory. It usually opens the first `user` message, can be the entire message, and repeats the `nonce` attribute in its closing tag.